**Collecting Standards and Templates in Claude for Manufacturing**

Claude for Manufacturing is a plugin in Anthropic's `claude-plugins-official` GitHub repository, published as a reference implementation that is not actively maintained. Its `onboarding` skill sets up a plant through a grouped interview, and two of those groups rely mainly on paperwork the plant already owns.

Group 8 covers four subjects. The first is the standards the plant is certified to, namely ISO 9001, AS9100 or IATF 16949, each with its revision. The second is the standard quality clauses imposed on suppliers: material certs, first article inspection, PPAP submission level and right-of-access for audits. The third is standard commercial terms for payment, freight, packaging, liability and tooling ownership. The fourth is approved suppliers by commodity, such as bar stock, castings, black oxide and heat treat. The skill asks for the clause list and the approved supplier list as documents instead of rebuilding them in conversation, because somebody in purchasing has them. Where the plant's ERP (NetSuite or Infor M3) is live, Claude is told to read the vendor list and ask only which vendors are approved for what, since an ERP holds vendors, not approvals.

Group 9 gathers five templates, each specific to the plant and often to a customer program. The NCR form feeds `ncr-writeup`, the 8D format feeds `root-cause-capa`, the quote layout feeds `quote-build`, the supplier RFQ package feeds `supplier-quote-request`, and the trade study memo feeds `trade-study-report`.

Each structure is derived from one real example and never from a generic version. A customer-required 8D has a contractual shape, and the skill holds that a plausible-looking substitute is worse than an admitted gap. Templates can be deferred freely, with no implied urgency: a plant that has not yet run a trade study has no reason to produce that memo template on day one.